**Code review: request settings for a tool-using agent on Claude Haiku 4.5**

The change under review turns on extended thinking (thinking type `"enabled"`, with a fixed budget) for an agent that calls the Claude API with Claude Haiku 4.5 and no betas. The proposed settings:

```text
model:          claude-haiku-4-5-20251001
thinking type:  "enabled"
budget_tokens:  2048
max_tokens:     2048
warm-up call:   max_tokens: 0
```

**Thinking type.** Approved. Extended thinking is deprecated, but Claude Haiku 4.5 has no adaptive thinking and no effort support. Claude Opus 4.5 also lacks adaptive thinking, though it accepts effort alongside the budget, so keep that difference in mind if the model changes.

**Budget.** Blocking. The value 2048 clears the 1,024-token minimum, but without interleaving (thinking between tool calls) `budget_tokens` must be strictly less than `max_tokens`. Equal values return a 400 error. Raise `max_tokens` or lower the budget.

**Warm-up call.** Blocking. The call tries to pre-warm the prompt cache with `max_tokens: 0`. Extended thinking answers that with a 400 error, so cache pre-warming can't be done in this mode. Delete the call.

**Fields not shown.** Please audit the shared request builder. With extended thinking, `tool_choice` can be only `auto` or `none`. The sampling parameters `temperature`, `top_p`, and `top_k` are limited while thinking is on, so any defaults need checking against those limits.

**History handling.** Confirm that the final assistant turn sent in each request starts with a thinking block. Otherwise the API serves that request with thinking off.